**Q: What happens in Claude Code's auto mode if the server simply doesn't review my session? And could that cost me anything?**

Claude Code can fall back to sending its own classifier requests, the checks it makes on actions when the server isn't doing the review. On some accounts those requests are billed, so the fallback can carry charges.

This outcome arises when a response completes with no review results, or when the server answers that it doesn't review this session. Two causes are the most common. One is an LLM gateway or proxy that drops the request for review or drops the results. The other is a platform, region, or credential that doesn't have server-side checks yet. If a gateway is responsible, ask whoever runs it to pass the review request and results through.